**Troubleshooting: "I want to do the Agent SDK workshop in Claude Code"**

**Situation.** You have Anthropic's Agent SDK workshop (anthropics/agent-sdk-workshop) in front of you, you already work in Claude Code, and you are looking for a way to run the exercises there instead of using the Claude Agent SDK directly.

**Cause.** That substitution does not work for this workshop. Its exercises target the Agent SDK's Python API in particular, which includes pieces such as `ClaudeAgentOptions` for defining the main agent, `client.query()` for invoking it and `AgentDefinition` for defining sub-agents. Swapping in Claude Code would remove the very thing that the exercises teach.

**Fix.** Run the exercises with the Python Agent SDK.

**"Is this wasted effort if Claude Code is what I use every day?"** No. The mental models you build in the workshop carry over directly to Claude Code, because both products are built on the same primitives: tools (capabilities the model chooses to call), sub-agents (workers that the main agent starts on demand) and hooks (callbacks that fire automatically on lifecycle events). What is specific to the workshop is the Python API. The way of reasoning about those three primitives applies in both places.

**"Where do I go once the workshop is done?"** If you want to build a real agent with the SDK, start at the home of the Python Agent SDK on GitHub, anthropics/claude-agent-sdk-python. The workshop puts that repository's README, together with its `examples/` directory, at the top of its list of places to begin.